**I'm planning to disconnect an app from Claude for a few days. What happens to the iOS Home Screen widgets Claude made that depend on it?**

Expect data loss. When you disconnect an app or turn off its connector, a custom widget that uses that app or connector loses its saved data. A widget that gets the app's content from a scheduled task loses its data if Claude also listed that app in the widget. The scheduled task itself keeps running, and its last content comes back once you connect again and open the Claude app. Custom Claude for iOS widgets are in beta on Pro, Max, and Ultra.